**I mostly live in Claude Code, and our designer works visually. How do we get work back and forth between design and code?**

Anthropic's June 17, 2026 update to Claude Design describes a route from each side. When a design is finished in Claude Design, it can be handed to Claude Code. Going the other way, you can start from a Claude Code session with this command:

```
/design
```

So your designer can finish a design and hand it off, while you can begin from the session you already have open. The update also lists `/design-sync`, which pulls in your design system. Claude Design was in beta on paid plans when Anthropic announced these options.